"Making agentic workflows trustworthy and verifiable with a custom DSL", a Code with Claude session about an agentic research assistant, linked architecture to values. Its description on claude.com reads: "Architectural choices as concrete instantiations of company values." The architecture in question has one component that outputs a plan in a custom Turing-incomplete language (the DSL, or domain-specific language), another that interprets the plan, and a "quiver" of models that executes concrete tasks.